# How thinking blocks travel between Claude Sonnet 5.6 and other models

A thinking block is the part of a Claude API response that carries the model's reasoning. When a conversation changes models partway through, the new model may or may not be able to read the blocks that the earlier model left in the history. For Claude Sonnet 5.6, the answer depends on the direction of the move.

Moving into Claude Sonnet 5.6 usually preserves reasoning. The model reads thinking blocks written by Claude Opus 5.5 and Claude Opus 5, which Claude Sonnet 5.5 is unable to do. A conversation that arrives from either of those Opus models, or from Claude Sonnet 5.5, keeps its reasoning. A conversation that arrives from Claude Opus 5.6 loses it.

Moving out is more restricted. Blocks from Claude Sonnet 5.6 carry over to one other model, Claude Opus 5.6, and the API drops them from requests to any other model. Claude Sonnet 5.5's blocks, by comparison, carry over to several models. The link with Claude Opus 5.6 is therefore one-way: reasoning passes from Claude Sonnet 5.6 to Claude Opus 5.6, but not back.

The API does the dropping per request, so an application should go on sending the full history after a switch. If the conversation later returns to Claude Sonnet 5.6, the model can then read its own earlier blocks.

A switch between the two Sonnet versions also changes the default effort level, the setting that influences how much the model thinks. Claude Sonnet 5.5 defaults to `high` and Claude Sonnet 5.6 to `medium`, so a request to Claude Sonnet 5.6 must ask for `high` explicitly to remain there. The same level name doesn't produce equal thinking on both models, which is a reason to test several levels on real tasks.